Chatbase includes analytics that let support managers quickly spot trends, such as multiple customers facing issues with a specific integration, and then drill down into the relevant tickets to understand root causes. Anthropic's case study on the Claude-powered platform says the analytics also help product teams identify improvement opportunities and help executives make data-driven decisions about customer experience improvements.